Trend charts, per-round diffs, and transcripts that open with tool calls and attachments rendered are features of only one of the claude-api skill's two eval report builders. The same builder shows all metric scores and side-channel columns in a sortable table of cases. A developer evaluating a Claude app will often not find it on disk, because extraction of the skill leaves out both the script and its `lib/`. That full viewer is `build-report.mjs`.